**Security controls with neither a pass nor a fail**

In the Claude Compliance API security posture results, three kinds of entry appear as Descriptive on the Security posture page and have the `rating` `descriptive`. An information-only control, such as Allowed email domains (`allowed_invite_domains`), only reports a value, always has a `null` `attestation`, and uses the `status` `descriptive`. A control that is irrelevant to the organization uses `not_applicable`. When the control's setting, or a different setting that determines whether the control applies, was unreadable, the status is `not_evaluated`.